**Q: My HTTP sessions expire and my stdio server sometimes exits. I figured I'd wrap every `mcpdo` command in reconnect logic. Is that necessary?**

Mostly not, because `mcpdo` connections self-heal. When the transport drops, whether from an expired HTTP session or a stdio child process that exited, the connection is re-dialed transparently the next time you use it, with the stored credentials.

There is one exception in this experimental MCP client from `@modelcontextprotocol/inspector`. An `auth_required` error needs you to run `connect` again:

```bash
mcpdo connect my-server
```

That error is the only case your wrapper has to handle by reconnecting.